**Continuing to work while Claude Code reviews your branch**

In a Claude Code terminal session, you don't have to stop working while a bug review is underway, and your conversation isn't filled up by the review. This works because the review is handed to a background subagent with a separate context window. The findings show up in the conversation when it finishes, and asking Claude to fix them is the next step. The command that starts this background review is `/code-review`.